# How to prepare and run `/privacy-legal:dsar-response`

These steps apply to the `dsar-response` skill in the `privacy-legal` plugin of anthropics/claude-for-legal, which drafts responses to Data Subject Access Requests (DSARs).

1. **Check your data handling before pasting.** The request will contain the data subject's personally identifiable information. The skill asks you to confirm that your session and output storage meet your data-handling requirements.

2. **Trim the request.** Redact whatever you do not need, such as ID attachments or unrelated email threads. Keep the subject's name out of filenames.

3. **Review the configuration.** Open `~/.claude/plugins/config/claude-for-legal/privacy-legal/CLAUDE.md` and read under `## DSAR process`. The skill draws four things from there: the list of every system holding user data, the method for verifying identity, the response SLA, and the split between routine handlers and escalation contacts. If the systems list is empty or out of date, the skill has Claude flag it, because the DSAR cannot be completed without it.

4. **Run the command**, followed by the request email or a description of it:

```
/privacy-legal:dsar-response
[paste the request email]
```

Phrases such as "DSAR came in" or "someone wants their data" are also listed as occasions to use the skill.

5. **Name the matter, if asked.** Matter workspaces, which keep a separate folder and context per matter, are off by default for in-house users, and the skill then works from practice-level context. When they are enabled and no matter is active, Claude is told to ask which one applies. Answer by running `/privacy-legal:matter-workspace switch <slug>` or by saying `practice-level`. For an active matter, the skill loads its `matter.md` and writes outputs to `~/.claude/plugins/config/claude-for-legal/privacy-legal/matters/<matter-slug>/`. Another matter's files stay unread unless `Cross-matter context` is `on`.